# Briefing: Keeping Claude Skills Small Enough to Perform

**Issue.** A Claude skill can seem slow, or responses can degrade while it is in use. Anthropic's "The Complete Guide to Building Skills for Claude" files this symptom under "Large context issues."

**Causes named by the guide**

- The skill's content is too large.
- Too many skills are enabled simultaneously.
- All content is loaded, instead of using progressive disclosure, the guide's term for the alternative to loading everything.

**Action 1: Trim SKILL.md.** SKILL.md is the file that holds a skill's frontmatter and instructions, and the guide advises keeping it under 5,000 words. Detailed documentation should move to `references/`, with SKILL.md linking to those files instead of carrying their text inline.

**Action 2: Reduce the number of enabled skills.** The guide asks readers to evaluate whether more than 20–50 skills are enabled at the same time. It recommends selective enablement and suggests considering skill "packs" for related capabilities.

**Related benefit.** Length also appears in the guide's treatment of a different symptom, in which a skill loads but Claude does not follow it. Overly verbose instructions are listed there as a common cause, and the remedies overlap with the ones above: write concisely, use bullet points and numbered lists, and shift detailed reference to separate files. The same list warns about buried instructions, so an author who is trimming SKILL.md can also move critical items to the top, mark them with `## Important` or `## Critical` headers, and repeat key points if needed.